An engineer who maintains his team's developer setup scripts sees npm finish installing `@anthropic-ai/claude-code`, finds a `claude` command on the machine, and still can't start Claude Code. He wants to understand how a command can exist and not work.

The npm package delivers Claude Code in two stages. First, it downloads the native binary, the real executable, as a per-platform optional dependency, for example `@anthropic-ai/claude-code-darwin-arm64`. Second, the package's postinstall step, a script that runs at the end of installation, replaces `claude` with that binary. Until then, `claude` is only a placeholder script.

If either the download or the postinstall step is skipped, the placeholder stays in place. His scripts therefore need to allow both stages, so he checks them for flags such as `--omit=optional`, which blocks the download, and `--ignore-scripts`, which skips the postinstall step.